# Worked example: rolling out Claude Desktop on 3P to staff without AWS tools

A company wants Claude Desktop on 3P, running on Amazon Bedrock, for its operations and sales staff. None of them has the AWS CLI. Staff log in to work systems with Okta, and the AWS account is commercial.

**Approach.** The administrator, Dana, picks in-app AWS sign-in (the `inferenceBedrockSso*` keys), which is intended for broad rollouts to users without AWS tooling. Sign-in happens through IAM Identity Center inside the app, devices have no prerequisite, and CloudTrail gets per-user identity.

**Models.** Dana consults AWS's list of models by region to verify that the Claude models she wants exist in the region she will set as `inferenceBedrockRegion`. In that region's Amazon Bedrock console she opens the **Model catalog**, selects each model, supplies use case details where AWS asks, and sends one playground request per model. Each first request accepts that model's end user license agreement and enables it account-wide. Her users need no AWS Marketplace permissions.

**Access.** In-app sign-in, like the named profile, gets per-user AWS credentials from IAM Identity Center. Dana therefore creates a permission set, assigns it to the account hosting Amazon Bedrock, and adds the staff groups. With a bearer token or identity provider sign-in she would not have created one.

**Federation.** As an optional step, she makes Okta the identity source for IAM Identity Center so that staff use their corporate credentials. Microsoft Entra ID or another SAML provider would serve too, and the per-device steps do not change.

**Values.** From the Identity Center **Settings** page she notes the AWS access portal URL (`https://d-xxxxxxxxxx.awsapps.com/start` or a custom subdomain), the Identity Center region (possibly different from the Amazon Bedrock region), the 12-digit ID of the assigned account, and the permission set name.